A reader who sees "2024A" beside "2025E" in an initiation report can tell an actual year from an estimated one by the letter. Consistency of that kind extends to other figures: "$2.5B" for billions, "$250M" for millions, "500bps" (basis points) for a small margin change, and an explicit YoY, QoQ or CAGR label every time. "Gross margin of 65% vs. 60% in prior year" is the accepted form, while spelling out "versus" is marked incorrect. These conventions come from the Task 5 Report Assembly reference of the initiating-coverage skill, in Anthropic's anthropics/financial-services repository.